**The API says my history changed. How do I get from that to the offending code?**

The Claude API can't name the line for you. On models with preserved thinking, such as Claude Fable 5.1, editing content before a thinking block invalidates it, and three surfaces report the break: the `input_transformations` array, the `anthropic-thinking-prefix-mismatch` header and the 400 error text. None of them identifies the application code responsible.

Narrow it down in three moves. The header's `pattern` and `changed_validated` fields say where in the request to look, though the header is unpublished and may be missing or change without notice. A diff of two consecutive requests shows what changed at that spot. A scan of your codebase then finds the code that wrote the change.